`caller` is an optional field, of type `BetaToolUseCaller`, on the browser tool use blocks in the Claude API's beta Messages reference, such as `BetaBrowserHoverToolUseBlock` and `BetaBrowserKeyToolUseBlock`. It records which party invoked the tool call. Two possibilities are described: the model made the call directly, or a server tool made it on the model's behalf.